**Closing steps of the C2 build**

The C2 build in the rfq-to-quote skill of Claude for Manufacturing ends with three outputs. Setups and operations are proposed by machine class from the Plant context, covering the faces each setup reaches, the fixture note, the features each operation cuts, and outside processes as their own operations, with every assumption on its operation. Questions for the estimator cover every inferred datum, every assumption that changes the operation list, and every tolerance tighter than the plant has demonstrated on that process. Cost-down ideas go in `cost_down_proposals`, which is internal and never goes to the customer.